A bakery owner keeps weekly ingredient costs in rows 2 to 9 of column B and wants a total underneath that still works when flour gets more expensive. Anthropic's xlsx skill, the spreadsheet instructions for Claude in the anthropics/skills repository, has a rule for this: "Use formulas, never hardcoded results." Claude is told to write the formula into the cell instead of adding the numbers in Python and pasting the answer:

```python
sheet['B10'] = '=SUM(B2:B9)'
```

The reason the skill gives is that the sheet must recalculate when its inputs change. A Python-computed total in B10 would be a fixed number, correct for that week's figures only. With the `SUM` formula in place, editing any cost in B2 through B9 changes the total in B10.